**I'd like a progress bar that moves as a Claude Managed Agents workflow goes from step to step. What should I watch?**

Use the two phase events, which Claude Managed Agents (beta) puts on the session's stream when the agent has dynamic workflows turned on. `workflow_run.phase_started` fires when a workflow run enters one of its phases, and it includes `workflow_run_id` and `workflow_run_phase_id`. When the run leaves a phase, `workflow_run.phase_ended` arrives with those same two fields and one more, `phase_started_id`.

SDK spellings vary:

| Field | Java | PHP | C#, Go |
| --- | --- | --- | --- |
| `workflow_run_id` | `workflowRunId` | `workflowRunID` | `WorkflowRunID` |
| `workflow_run_phase_id` | `workflowRunPhaseId` | `workflowRunPhaseID` | `WorkflowRunPhaseID` |
| `phase_started_id` | `phaseStartedId` | `phaseStartedID` | `PhaseStartedID` |